**Q: We're about to start wiring Airwallex into our app, and I'm curious whether the Airwallex connector for Claude helps only at the beginning or all the way through. Which stages does it cover?**

According to its Claude marketplace listing, the Airwallex Developer MCP server (MCP stands for Model Context Protocol) supports the developer lifecycle across several stages. The listing names them in order: knowledge search, troubleshooting, simulations and go-live testing. So the claim covers more than early research; it extends through working out problems, simulating outcomes and testing ahead of launch. The listing's wording is "developer lifecycle support from knowledge search, to troubleshooting, to simulations and go-live testing."